If a request to remove a user from a workspace through the Claude API fails with HTTP status 403, check `error.details.error_code` in the response body. The endpoint-specific code listed for the beta Delete Workspace Member endpoint is `sandbox_egress_restricted`, and 403 is the status that goes with it. Error handling for this call should also allow for the Claude API's general HTTP errors, since any method may return those as well.